The `/apollo:prospect` skill of the Apollo plugin for Claude Code and Cowork is marked `user-invocable: true`, and its argument hint reads "[describe your ideal customer]". Whatever the user types after the command reaches the skill as `$ARGUMENTS` and is treated as the description of the ideal customer. Two sample invocations:

```
/apollo:prospect VP of Engineering at Series B+ SaaS companies in the US, 200-1000 employees
/apollo:prospect SDR leaders at companies using Salesforce and Outreach
```